The `/cost` endpoint of Claude Platform's Usage and Cost Analytics API (beta), `/v1/organizations/analytics/cost`, allows two splits beyond its ordinary grouping: `cost_type` and `token_type`. They sit outside the cap of five `group_by[]` dimensions. The extra rows they create are also exempt from `limit`, the parameter that counts rows per page. One option from the Admin API's legacy cost report has no place on this endpoint, namely grouping by `description`.